**Q: Week 12, no results. Extend the pilot?**

Probably not. Anthropic's Enterprise AI Transformation Guide tells organizations to resist the urge to extend AI pilots indefinitely. Its wording is that "if you're not seeing results by week 12, you likely need to adjust your approach or use case, not your timeline." Week 12 is the end of the 8-12 week range that the guide gives for most successful pilots. By that point the expected signals are already due: measurable efficiency gains typically emerge by week 4-6, and quality improvements and adoption patterns become clear by week 8-10.